A request that lists a skill's versions on the Claude API can carry a version string and a workspace ID as HTTP headers, and both of them are marked optional. On List Skill Versions (`GET /v1/skills/{skill_id}/versions`), the version string, for example `2026-10-21`, goes in the header named `anthropic-version`. The workspace ID goes in the header named `anthropic-workspace-id`.